Hanna administers build infrastructure, and her company runs its Claude Code project threads in a self-hosted environment. Engineers report that the custom slash commands and review helpers checked into their repositories never show up during tasks.

This is expected in Claude Code Projects, which is in public beta. A cloud thread, the session that Claude starts for one task, usually loads skills, agents, and commands from the `.claude/` directory of each project repository. A cloud thread in a self-hosted environment does not load them.

Hanna's fix is to add the skills, agents, and commands to the runner image. Asking Claude for a new thread is the remedy for a different case, such as a thread started before October 1, 2026. For a self-hosted environment, the change belongs in the image.